`web_search_20260318` and `web_fetch_20260318` are tool types that enable web search and web fetch on the Claude API. Each is declared as an entry in the request's `tools` array, with a `type` and a `name`. Both run server-side, so the declaration is all that the application supplies.

```json
{
  "tools": [
    { "type": "web_search_20260318", "name": "web_search" },
    { "type": "web_fetch_20260318", "name": "web_fetch" }
  ]
}
```